`desired_ttl_seconds` is an optional query parameter of the Claude API's beta Record Heartbeat endpoint, which maintains the lease on a work item in a self-hosted sandbox environment. It takes a number: the desired TTL (time to live) in seconds. The effective TTL applied to the lease comes back in the response field `ttl_seconds`. This request asks for the TTL held in `$TTL_SECONDS`:

```bash
curl "https://api.anthropic.com/v1/environments/$ENVIRONMENT_ID/work/$WORK_ID/heartbeat?desired_ttl_seconds=$TTL_SECONDS" \
    -X POST \
    -H 'Content-Length: 0' \
    -H 'anthropic-version: 2026-10-21' \
    -H 'anthropic-beta: managed-agents-2026-04-01' \
    -H "Authorization: Bearer $ANTHROPIC_API_KEY"
```